**Key's working again after about an hour and organization webhook events are flowing. All endpoints show `enabled`. Am I done?**

One job is left: catching up. When Anthropic can't use the customer-managed encryption key on your default workspace, organization webhook endpoints (beta, Claude API) stay enabled, and deliveries resume once the key is usable, which matches what you see. The events that couldn't be delivered during that hour were dropped, though, and Anthropic won't send them later or tell you about them. Check the underlying resources directly. For encryption key events, list your keys and validate each one. For customer-owned storage events, list your buckets and look at `status.healthy` and `status.last_checked_at` on each bucket that the daily check covers.